To save setup time, a startup founder runs his whole browsing agent in one long-lived container. The browser, the agent's code, the API key and a shell tool's working folder all sit together, and the browser profile is still signed in from earlier testing.

The beta browser toolset (`browser_toolset_20260801`) in the Anthropic TypeScript SDK calls for a different layout, because visited pages can steer the model. The browser gets its own container or VM for each session, set up with:

- a fresh profile and no credentials
- no mounts other than the upload roots (the directories that files may be uploaded from) and the download directory
- no filesystem shared with other tools that the model can call

Three things stay outside that container or VM: the model loop, the toolset and the API key. His shell tool's folder must not be mounted in the browser's container either.